**No errors jump out of the new tunnel client's log, though I can't find `relay authenticated` in it either. Good enough to move on with the no-gap change? (Claude Enterprise MCP tunnel, Docker Compose.)**

No, that's a failed check. In this procedure `NEW` names the second Compose project, and the output of `docker compose -p "$NEW" logs tunnel-client` has to meet two requirements: `relay authenticated` is present, and no `at capacity` line appears. Missing the first or seeing the second means you stop.

Take the new project down before another attempt:

```bash
docker compose -p "${NEW:?}" down
```

Also undo or correct your edit immediately, since the first project reads the same files when it restarts.